Stripping a version string from a tool description is a correct repair, but shipping it to every live session at once changes text that existing `thinking` blocks were signed against. On Claude API models with preserved thinking, such as Claude Fable 5.1, that mismatch drops reasoning or fails the request, so the repair itself causes breaks. The same risk applies to cleaning up the system prompt or the first message. With some exceptions, running conversations avoid it by keeping the `system`, `tools` and opening message of their last successful request.